# Questions and answers: Salesforce settings under Desktop 3P

**Where in the Enterprise Admin Console is Salesforce configured for Claude Desktop?**
On two pages, both reached from claude.ai → **Organization settings** and listed under **Desktop 3P**. **Plugins** holds the marketplace that supplies the Salesforce plugin, and **Connectors** holds the entry for Salesforce's hosted MCP server.

**How is the marketplace added?**
Under **Plugin marketplaces** on the **Plugins** page, click **Add**. **Salesforce** appears under **From partners**. The new entry should show `claude-prod-ga` as its **Ref** and an empty **Installation** field when you click **Save changes**.

**What does that mean for users?**
The marketplace stays **available**, and each user installs the plugin once.

**Can the plugin install itself on every device?**
Yes. Set the installation preference to `auto_install` and give the ref as a full 40-character commit SHA. The SHA is required, so `claude-prod-ga` has to be replaced.

**Which template starts the MCP server entry?**
The blank one. Under **Managed MCP servers** on the **Connectors** page, click **Add → Blank**.

**What goes into it for a production org?**
**Name** is `salesforce`, **Transport** is **Streamable HTTP**, and **URL** is `https://api.salesforce.com/platform/mcp/v1/platform/headless`. For **OAuth**, select **Bring your own client**. **Client ID** takes the Consumer Key of the agent that a Salesforce admin registered for Claude Desktop in Salesforce's Headless Toolkit App. **Authorization server** is `["https://login.salesforce.com"]`, and **Callback host** is `localhost`. Finish with **Save changes**.